**A failed login check in the proxy's container**

Running a container under a numeric user ID that has no matching account entry in the image leads to a failed login check. The fix is to add an account for that ID when building the image, for example with `useradd --uid 10001` if the pod runs as user 10001. The check belongs to `doctor`, a command of the self-hosted Agent Proxy for Claude Code, which is in public beta. An account entry for the proxy's user ID is one of the image requirements for running that proxy in a Kubernetes pod.